**Code review: a prompt change for a ticket-sorting feature on the Claude API**

The pull request revises this prompt:

```
Sort the support ticket below into one category: billing, shipping or other.

<ticket>
My package arrived a week late.
</ticket>
```

The author's note reads: "Added XML tags around the ticket. Tried four tickets by hand, adjusted the wording for one odd case, and it looks fine."

**Reviewer, on the edit.** Structuring a prompt with XML tags is a prompt engineering technique, as is multishot prompting. Both belong to the toolkit for crafting effective prompts, and they help Claude understand exactly what is asked and how to respond. I have no objection to the change itself.

**Reviewer, on the testing.** Four trials and one tweak beat a single run. They still leave the feature exposed, because users often do very unexpected things that we haven't considered. This is a trap that engineers commonly fall into, serious applications included, since we all tend to underestimate how many edge cases real users will hit.

**Author.** Should I keep polishing the wording?

**Reviewer.** More polish is more prompt engineering. The missing piece is prompt evaluation, which sets aside how the prompt is written and measures its effectiveness through automated testing. A data-driven, evaluation-first approach would let us:

- identify weaknesses before they become production issues
- compare the old and new prompt versions objectively
- iterate with confidence, based on measurable improvements
- build a more reliable application

**Requested change.** Run both versions of the prompt through automated tests and attach the comparison to this pull request.